**Q: Has Anthropic written anything that goes past the basics of Claude Code hooks? I already use Claude Code every day.**

Yes. Anthropic published "Claude Code power user customization: How to configure hooks" on December 11, 2025. It is written for developers who already know Claude Code basics and want advanced configuration. Hooks are custom shell commands that Claude Code runs automatically when certain events occur in a session. The article sets out to explain four things: the eight hook types, when to use each one, how to configure them, and how to debug them when something goes wrong. Its stated aim is to help developers automate repetitive tasks, enforce project rules and inject dynamic context into coding sessions.